**Who added the document that is now gone?**

A consulting firm's knowledge-base tool credits contributors for material added to Claude projects. One text document has since been deleted, so its metadata request returns 404 `not_found_error`. The developer still wants to fill in the contributor and date.

The Compliance API Activity Feed can help. Find the `claude_project_document_uploaded` activity record for the deleted project document (an ID of the form `claude_proj_doc_...`). The record shows:

- who uploaded the document
- when it was uploaded
- which project it went to

The record does not include the document's name, so a title column cannot be filled from it. This route suits cases where metadata is all that is needed. To confirm the deletion first, call `GET /v1/compliance/apps/projects/{project_id}/attachments` and check that the document is absent.